**Which error follows which change on GitHub**

A name in your saved copy of a Claude Tag Bundle's repository list may be out of date. The beta Claude Tag API (Claude Enterprise organizations only) refuses such a name as follows:

| Change on GitHub | Response |
| --- | --- |
| Repository renamed | `400` with `repository_renamed` |
| Repository transferred to another connected GitHub organization | Can be `repository_renamed` |
| GitHub organization renamed, former `owner/*` sent | `repository_not_available` |

If another repository or organization now holds the old name, the API sometimes accepts it, which can open access to a repository you didn't intend.